**What Claude Opus 5 is designed to do**

Claude Opus 5 targets complex agentic coding and enterprise work. "Agentic" work means that the model carries out a task over many steps, typically by calling tools, and Claude Opus 5 is especially strong when such work has a long horizon. Teams moving from Claude Opus 4.8 have a workable starting point, since prompts written for that model already perform well on Claude Opus 5 without changes.

The coding gains are largest where the work is hard. Features that touch many files, sizeable refactors, and feature work carried from start to finish are where Claude Opus 5 is strongest. Simple jobs such as a single-turn edit also go well, but the gap over earlier models is narrower there.

How a task is handed over matters too. Claude Opus 5 finishes the whole job and doesn't leave stubs or placeholders for someone else to fill in. Its best results come when the full specification arrives at the start and the model is then left to run.

Long tasks accumulate a lot of material, and the context window (the amount of text the model can work with at once) has room for it. On Claude Opus 5 the window is 1M tokens, a figure that is the default as well as the maximum. Across that entire span, the model's reasoning, tool calling and instruction following remain consistent.